The advisor tool (type `advisor_20260301`, beta in the Claude Messages API) lets an executor model consult a higher-intelligence advisor model. Besides its own parameters, which are `type`, `name`, `model`, `max_uses`, `max_tokens` and `caching`, its definition accepts the generic properties available on any tool definition. There are four of them: `cache_control`, `allowed_callers`, `defer_loading` and `strict`.